Because an attacker can often drive a state machine cheaply, requiring more protocol steps before code is reached is the weakest of the four kinds of gating in the Claude Security plugin's Default Attack Surface Reduction stage. Authentication, interaction and configuration gating are preferred wherever they can be used. Session depth still helps with ordering checks within a pre-authentication attack surface. The stage names this axis protocol session state depth, with levels going from the first message, through negotiation, to a deep and established session.